**When did Claude start making real files like spreadsheets and slide decks?**

Anthropic announced the capability on September 9, 2025. From that date Claude could create and edit Excel spreadsheets, documents, PowerPoint slide decks and PDFs directly in Claude.ai and in the desktop app. Before then, a user received text responses or in-app artifacts. With file creation, the user describes what is needed, uploads any relevant data, and gets ready-to-use files back.